**Q: Total beginner with the Zoom Video SDK on Windows here! I really just want video on screen. Where do I start, and what comes after?**

The Zoom plugin's `video-sdk/windows` skill recommends this order for newcomers, with video coming late:

0. Read the overview, `windows.md`.
1. Learn the architecture pattern, Singleton → Delegate → Subscribe.
2. Fix build errors, covering SDK header dependencies and the required include order.
3. Implement JWT authentication and session join.
4. Fix callback issues, since callbacks don't fire without a Windows message loop.
5. Implement video, choosing between the Canvas API, where the SDK renders, and the Raw Data Pipe.
6. Troubleshoot remaining issues with the quick diagnostic checklist and error code tables in `troubleshooting/common-issues.md`.